**Q: Our gateway receives Anthropic Messages requests from Claude Code and calls Amazon Bedrock's InvokeModel API. What do I have to do to each request so auto mode's server-side review actually gets requested?**

Your gateway needs to do two things. First, read the `anthropic-beta` request header that Claude Code sends, take the values that Amazon Bedrock accepts, and place them in the request body's `anthropic_beta` field as an array. The value for auto mode's server-side classifier review has to be among them. Note the spelling: the header name has a hyphen and the body field has an underscore. Second, leave the `safeguards` field in the body when you forward it. The review isn't supported through Bedrock's Converse API, so these steps apply to InvokeModel.